**Q: I keep seeing "MCP Client" and "Client Session" in Python MCP code, and I honestly can't tell whether they're two names for one thing. Which part do I write myself?**

They are two components. In the Python Model Context Protocol (MCP) client built in the Claude Academy course "Building with the Claude API", the Client Session is the actual connection to the MCP server, and it is part of the MCP Python SDK, so you do not write it. The MCP Client is a custom class that you create to make the session easier to use. In the course's `mcp_client.py`, the chain runs from the MCP Client class to the Client Session, and from the Client Session to the separate MCP server.